**Q: `/feedback` is disabled for me in Claude Code. Where do I report a bug?**

Open an issue at https://github.com/anthropics/claude-code/issues. This is the route for reporting a bug when `/feedback` answers with "/feedback is disabled by your organization's policy", whether the cause is your organization's policy or an earlier refusal by the feedback service.

Those issues are public and anyone can read them. Leave out your code, your session transcripts, and anything else confidential when you describe the problem.

If the cause was a refused report, the message lasts seven days from that refusal on that machine. After that you can send a report from Claude Code again to see whether the service still refuses it.